`vector_search`, the Python retrieval function in the Claude Cookbook tutorial "How to build a RAG system using Claude and MongoDB" (March 6, 2024), finds documents by the similarity of their embeddings to the query's embedding. In this naive RAG (retrieval-augmented generation) system it can return articles that are only loosely related to the question. The sample run shows this: the query "Give me the best tech stock to invest in and tell me why" retrieved, among its five results, "3 Millionaire-Maker Hydrogen Stocks to Buy Before the Window Closes".

```python
get_knowledge = vector_search(query, collection)
```